Plain Java `enum` classes are avoided in the Anthropic Java SDK because they are not trivially forward compatible. If the Claude API were updated to respond with a new enum value, an SDK built on closed enums could throw a runtime exception. The SDK uses open, enum-like classes such as `Model` and `AnthropicBeta` instead, which can be constructed from any string through `of(String)`.